**Q: How do I let a Claude Agent SDK agent look at files and change them without approving each action? And are the setting names the same in Python and TypeScript?**

Two options do this, and the spelling differs by language. The tool list, `allowedTools` in TypeScript or `allowed_tools` in Python's `ClaudeAgentOptions`, pre-approves the tools you name, such as `Read` and `Glob`. File changes can be auto-approved with the permission mode: setting it to `acceptEdits` approves edits automatically. That option is `permissionMode` in TypeScript and `permission_mode` in Python.

Python:

```python
from claude_agent_sdk import ClaudeAgentOptions

options = ClaudeAgentOptions(
    allowed_tools=["Read", "Glob"],
    permission_mode="acceptEdits",
)
```

TypeScript, inside the object passed to `query`:

```typescript
options: {
  allowedTools: ["Read", "Glob"],
  permissionMode: "acceptEdits"
}
```